**The Claude Code install finished without errors, but typing `claude` gives "command not found". Where did it put the thing, and why can't my terminal see it?**

The Claude Code installer puts the program here:

- macOS and Linux: `~/.local/bin/claude`
- Windows: `%USERPROFILE%\.local\bin\claude.exe`

Your shell looks for programs in the directories listed in PATH. When installation succeeded but `claude` returns `command not found` or a `not recognized` error, the install directory is missing from that list.

So the folder to get into PATH is `~/.local/bin` on macOS and Linux, or `%USERPROFILE%\.local\bin` on Windows. First confirm the program is really at that location, then check whether its folder appears in your PATH. The PATH fix is permanent, so you apply it once.